An agent that ships code could be handed a shell script with credentials, or it could be given an allowlist of specific actions. The allowlist comes from turning deploy, status and rollback into tools scoped to each environment, so the workflow that wrote and tested a change can also ship it and roll it back inside gates the organization defines. MCP is the mechanism that Anthropic's AI-native SDLC playbook recommends for exposing deployment to Claude this way.